**Q: I committed `enableAllProjectMcpServers` to our repo's `.claude/settings.json` so teammates can skip approvals. After a fresh clone, `claude mcp list` still says `⏸ Pending approval`. Is this a bug?**

No, Claude Code does this on purpose. A cloned repository can't approve its own MCP (Model Context Protocol) servers. Until a folder is trusted, `claude mcp list` and `claude mcp get` read approvals for `.mcp.json` servers only from settings files that aren't checked into the repository. Both `enableAllProjectMcpServers` and `enabledMcpjsonServers` in the committed `.claude/settings.json` are ignored there, so the server stays pending and is neither connected nor health-checked.

Each teammate trusts the workspace by starting Claude Code in the clone and accepting the workspace trust dialog:

```bash
claude
```